**Inspecting one API key programmatically in the Claude API**

For programmatic key management, an organization can look up information about one of its Claude API keys by ID, provided the request is made with an Admin API key. The response never contains the secret value of the key being looked up. Viewing or creating one's own keys is done on the Claude Console's API keys page instead. The lookup is the Admin API's Retrieve API Key endpoint:

```
GET /v1/organizations/api_keys/{api_key_id}
```